A pharmacy-stock assistant got past an error by adding a header and a mid-chat tool definition, and now its developer sees a full prompt-cache miss when the first such tool arrives. Every tool in its `tools` array is marked `defer_loading: true`.

That is the known cost of an all-deferred setup with the Claude API beta `inline-tools-2026-09-15`, which defines tools by value in an appended `role: "system"` message. When every tool is deferred, the request is accepted only if it sends that header and `messages` contains a `tool_addition` block; otherwise it is a 400. Even when accepted, the first tool defined by value costs one full cache miss.

The recommended arrangement is to leave at least one tool in `tools` non-deferred from the first request onward. A tool search tool counts, so the assistant can keep its stock tools deferred and let the search tool be the non-deferred entry.